# Job review: a cost-code report that stalled, then drifted

This example follows a nightly job that totals claude.ai chats per cost code for a Claude Enterprise organization that is eligible for tags. The job uses the Compliance API. It pages through List chats and reads each chat's `tags` object, which maps every tag key to its present value, as in `{"cost_code": "CC-4410"}`. Get chat messages returns the same object. Users can tag only chats that are not in a project.

**First fault: the job quit on a 503.** When the API cannot read a chat's tags, the request fails with a 503 error. On List chats the failure is not confined to that chat: a single chat with unreadable tags takes down the entire page of results. The job treated the error as fatal. The fix retries the same request with backoff.

**Second fault: old codes stayed in the report.** The job refetched only chats with a newer `updated_at`. Changing a tag might leave `updated_at` untouched, so some edits were never picked up. The fix adds a read of the `claude_chat_tags_updated` activity in the Activity Feed and refetches the chats' current tags.

**Limits the team recorded:**

1. The activity names the changed tag keys by ID only (prefix `tkey_`). It contains neither the key's text nor any value.
2. Turning a `tkey_` ID into text means getting the tag key by its ID, which takes an Enterprise Admin API key with the `read:project_tags` scope.
3. A chat moving into or out of a project records no `claude_chat_tags_updated` activity, so the feed does not signal those moves.